Nadia runs marketing for a small skincare brand and already does much of her planning in Claude. She advertises on Snapchat and wonders whether she can handle that work in Claude too, from setting up ads through to seeing how they did.

The Claude marketplace lists a plugin for this called Snapchat Ads by Markifact. Its stated purpose covers three jobs: creating Snapchat Ads, managing them and reporting on them, all in Claude. That matches the span of Nadia's question, since she wants one place for launching ads, looking after them and reviewing results. Markifact's listing adds that every change waits for the user's approval, so Nadia would sign off on each one. The listing is at https://claude.com/marketplace/plugins/snapchat-ads-by-markifact.